**Both the Google Cloud and Azure configs for a customer-managed key on Claude Platform have a `key_name`. I assume it holds the same kind of value in each?**

The field name matches, but the contents differ. In the `provider_config` that the Admin API takes for a customer-managed encryption key (CMEK), `"type": "gcp"` expects the full resource name of the key, covering project, location, key ring, and key. With `"type": "azure"`, you give the key name alone, and the vault goes in the separate `vault_uri` field, next to `tenant_id`.

```python
# with "type": "gcp"
gcp_key_name = "projects/<your-project-id>/locations/<region>/keyRings/<your-keyring-name>/cryptoKeys/<your-key-name>"

# with "type": "azure"
azure_key_name = "<your-key-name>"
```